**I keep hitting my limits in Claude Code and can't tell what's eating them. Can it show me? And if I report a bug from early in a long session, is that part lost once the context gets compacted?**

Run `/usage`. Claude Code 2.1.149 gave it a per-category breakdown of what is driving your limits usage, covering skills, subagents, plugins and the cost of each MCP server.

The early part of the session still reaches your report. That same release improved `/feedback` reports to include the conversation that happened before context compaction, which makes issues from earlier in long sessions easier to triage.